**Specify fully, then step back**

For a feature that touches many files, the most productive approach is to state the whole specification at the outset and allow the model to work through it. That is how Claude Opus 5 delivers its best agentic coding results. The advice applies equally to larger refactors and to features built end to end, the kinds of hard work where the model is strongest. A developer briefing it this way can expect the task carried to completion, not code dotted with placeholders or stub functions.